**When Claude Desktop's browser asks about local network access**

Claude Desktop's built-in browser asks the user for a decision the first time an HTTPS site tries to reach something local. Two cases trigger the question: the site attempts to reach an app on the user's computer, or it attempts to reach a device on the user's network. The user then decides whether to allow it. The prompt is tied to the first such attempt by that site.